"I want to complete all 5 tasks for Tesla" is an example of an explicit request for an entire equity research workflow in one go. The prescribed response has three parts: Claude declines to chain the tasks, explains the one-task-at-a-time limitation and asks whether the user wants to begin with Task 1, Company Research. These instructions belong to initiating-coverage, the initiation report skill in Anthropic's GitHub repository anthropics/financial-services.